**Q: What exactly gets checked in a `crm-autopilot` deal cleanup?**

Seven items. The cleanup checklist in `crm-autopilot`, a skill in Anthropic's small-business plugin, covers these parts of a CRM deal:

1. Last activity date
2. Next step
3. Deal stage
4. Close date
5. Amount
6. Associated contacts
7. Notes hygiene

The skill instructs Claude to work through every item on the checklist. Whatever turns up is presented as a review list, and Claude is told to write to the CRM only the changes that the user approves.